**`can't be used` in remote-server.log after adding a Claude Desktop SSH time limit. Fix?**

The settings file `/etc/claude-desktop-ssh/settings.json` on your Linux host needs to be fixed by root. Check three conditions:

- **Value**: `unattendedLimitMinutes` is a whole number with no quotes. `0`, negative numbers, fractions, and an empty file are errors.
- **Owner and mode**: root owns the file and every folder above it, and other accounts can read but not write them, as with `0644` on the file and `0755` on the folders.
- **File system**: the file and its folders are on the machine's own disk or in the container's image, not a network share.

Until it's fixed, remote servers on the host start no new Claude Code engines, and each keeps the limit it already read, or only the default 30 days if it read none.